A mistyped bookkeeping command can be fixed and repeated during a `/math-proof:siege` run. The math-proof plugin's skill states that rerunning is safe when the script that checks for finished worker answers prints an ERROR line in place of its report. The correction is to put the run directory ahead of the query file stems (names like `round2_q1`), which gives the form `SCRIPT answers DIR {Q1} {Q2} …`, with `SCRIPT` for the script and `DIR` for the directory. The command concerned is `answers`.